`password`, `zak`, `tk` and `userEmail` are the conditional authentication parameters of `client.join()` in the Zoom Meeting SDK Web Component View. All four are strings. The partner-built Zoom plugin in anthropics/knowledge-work-plugins documents when each is required: `password`, spelled in lowercase, if the meeting has a password set; `zak`, the host's ZAK token, when starting as host; `tk`, the registrant token, for registration; and `userEmail`, the user's email, for webinars.

```javascript
await client.join({
  signature: signature,
  sdkKey: sdkKey,
  meetingNumber: meetingNumber,
  userName: userName,
  password: password,  // lowercase!
  userEmail: userEmail,
});
```